**Posting updates to Teams from a Claude chat**

Devon runs a support shift. Claude writes his handover notes, and he pastes them into a channel, answers a thread, and messages a colleague he has never chatted with. He asks his administrator what Claude would need to post these directly.

Claude's Microsoft 365 connector has four Teams write tools, exposed when an organization enables write tools:

- `teams_send_chat_message` sends a message in an existing chat and needs `ChatMessage.Send`.
- `teams_send_channel_message` posts or replies in a channel and needs `ChannelMessage.Send`.
- `teams_reply_channel_message` replies in a channel thread and also needs `ChannelMessage.Send`.
- `teams_create_chat` starts a new chat and needs `Chat.Create`.

For the colleague with no existing conversation, `teams_create_chat` is the one that opens it. Claude can't change Teams settings, memberships or permissions.